# Timeline of an MCP app widget

An MCP app widget is an interactive piece of HTML that a host renders inline in chat, built with the `@modelcontextprotocol/ext-apps` package. The `build-mcp-app` skill in Anthropic's `mcp-server-dev` plugin describes its life in seven stages.

1. **Tool call.** Claude calls a tool that has `_meta.ui.resourceUri` declared.
2. **Mount.** The host fetches that resource, which is the widget's HTML, and mounts a fresh iframe for this call.
3. **Connection.** The widget's script runs, sets its handlers and calls `await app.connect()`.
4. **Data arrives.** The host pipes the tool's return value to the widget, which fires `ontoolresult`.
5. **Interaction.** The widget renders and the user works with it.
6. **Outbound messages.** As needed, the widget calls `sendMessage` (a visible chat message), `updateModelContext` (a silent update to Claude's context) or `callServerTool` (a direct call to a tool on the MCP server).
7. **Persistence.** The iframe stays in the transcript. When the same tool is called again, the host mounts another iframe alongside the first.

Nothing in this sequence is a "submit and close" step. Each instance lives on for a long time, yet no instance is reused for a later call.

Stage 7 has a side effect. Since older iframes remain mounted, a user can click a stale widget and cause it to call `sendMessage` after a newer widget has already rendered. The skill calls this situation supersession and recommends detecting it with a `BroadcastChannel` and making the older instances inert.